Old pods on Helm must all be gone, and every added Docker Compose host must hold the new server certificate, before you test a Claude Enterprise MCP tunnel that is moving to a certificate authority (CA) added by setup. This wait starts after the install's CA fingerprint is found to match that added CA, and it ends with a tool call test. For research preview tunnels, the steps apply only from release 3.0.0.